**Running vector search without calling an embedding API**

When the thing you want to match is already a document with an embedding, vector search needs no call to an embedding provider. The seed data in the Claude Cookbook's MongoDB Atlas example for Claude Managed Agents ships with precomputed embeddings, so the Python notebook looks up a pending transaction and reuses its vector to retrieve the three nearest decided cases. The lookup is `coll.find_one` on the transactions collection, and the search pipeline comes from `build_vector_pipeline`.

```python
query_doc = coll.find_one({"transaction_id": "txn-review-struct"})  # a pending case
hits = list(coll.aggregate(build_vector_pipeline(query_doc["embedding"], limit=3)))
for h in hits:
    print(f" {h['transaction_id']}: {h['text'][:72]}")
```